**Q: I write workflows that pass totals between steps. How does Anthropic's Small Business plugin want a company-wide total handled once it reaches a channel-specific skill?**

As context only. The plugin's chain-seams guide, which covers errors at the handoffs between skills, allows a total to be passed down a chain but bars it from any ratio computed by a skill that measures a narrower universe. Return on spend, conversion, revenue per channel and share of product are each computed against the base that the channel can actually touch, and the output names both figures. The guide's sample wording reads: "Online revenue was USD 23,653 of the quarter's USD 971,794. Ad return below is against the online figure, because that is the only revenue these campaigns could reach."